# Worked example: bringing one customer live on an EFS workspace in the Claude Console

A software company builds on Claude Platform and serves a customer called Northwind. Northwind holds its own Google Cloud Storage bucket for Enterprise Frontier Safeguards (EFS). Anthropic has approved Northwind's user profile, and the company has already connected the bucket and registered Northwind's encryption key.

**Creating the workspace.** An Organization Admin opens the Workspaces page in the Claude Console and follows **Create workspace**. She selects **Use this workspace exclusively for one of your customers** and **Enterprise Frontier Safeguards**. For both storage settings she picks Northwind's bucket, and she also selects Northwind's key. A customer with no registered key would simply have no key to select.

**Testing.** No real traffic moves yet. An engineer sends a few test requests through the new workspace, each carrying Northwind's user profile ID, to confirm that objects arrive. Northwind's team does the checking on its side, looking in its own folders of the Cloud Storage bucket for new objects.

**Reading the results.** Northwind notices that its Transcripts contain no system prompt. That is expected on Claude Platform: Transcripts for a customer with their own bucket exclude the serving company's system prompt, tool definitions, MCP server definitions, and output schemas.

**Going live.** With the objects confirmed, the company routes all of Northwind's requests through the linked workspace and includes Northwind's user profile ID on each one.